# Manual loop or tool runner: choosing how to drive tool use in the Claude SDKs

When Claude requests a tool (a function that your code executes), something has to run it, return the result and call the API again. You can write that cycle yourself or delegate it to the SDK's tool runner.

## Writing the loop yourself

In the Claude TypeScript SDK, the manual version is a `while (true)` around `client.messages.create({ model, max_tokens, messages, tools })`. When `response.stop_reason !== "tool_use"`, it prints the `text` blocks and breaks. Otherwise it appends `{ role: "assistant", content: response.content }`, converts each `tool_use` block to a `tool_result`, and appends `{ role: "user", content: toolResults }`. The costs are a lot of code for simple lookups and a handwritten JSON schema for each function.

## Delegating to the tool runner

The tool runner removes both costs: each tool is defined once, and the whole tool use / tool result cycle happens inside the runner. It is a beta feature, available in the Claude SDKs for TypeScript, Python, Ruby, C#, Go, Java and PHP.

For TypeScript, the recommended helper is `betaZodTool()` from `@anthropic-ai/sdk/helpers/beta/zod`. It describes a tool with a short schema in Zod, a library for declaring and validating the shape of data. Zod 3.25.0 or later is required, and a fresh `npm install zod` provides it. With `weatherTool` and `forecastTool` built by that helper and `messages` holding the user's question, the loop reduces to this:

```typescript
const runner = client.beta.messages.toolRunner({
  model: "claude-sonnet-5",
  max_tokens: 1024,
  messages,
  tools: [weatherTool, forecastTool],
});
const finalMessage = await runner;
```

Awaiting the runner yields the last message once all tool calls have settled, with the answer in its `text` blocks.

## Which to pick

- Choose the runner when you have many functions to expose and can accept a beta feature.
- Choose the manual loop when you want the code that checks `stop_reason` and pushes results to be your own.